**Briefing: how the Brevo plugin's 21 tools divide up**

The Claude marketplace listing for Brevo names 21 tools, the operations that Claude can use once a Brevo account is connected. They span ten areas: the account, senders, contacts, attributes, lists, segments, email campaigns, A/B test analytics, SMS campaigns and templates.

**Account level, two tools.** One concerns the account itself and the other concerns senders:

- `accounts_get_account`
- `senders_get_senders`

**Contacts and audience, eight tools.** This is the largest group, and every name in it contains "get":

- `contacts_get_contacts`
- `contacts_get_contact_info`
- `contacts_get_contact_stats`
- `attributes_get_attributes`
- `lists_get_lists`
- `lists_get_list`
- `contact_import_export_get_contacts_from_list`
- `segments_get_segments`

The tool for the contacts in a list carries the prefix `contact_import_export_`, unlike the two list tools, which begin with `lists_`.

**SMS campaigns, three tools.** Two are "get" tools and one is a "create" tool:

- `sms_campaigns_get_sms_campaigns`
- `sms_campaigns_get_sms_campaign`
- `sms_campaigns_create_sms_campaign`

**The remaining eight.** Email campaign management accounts for three tools, A/B test analytics for one and templates for four.

Counted by the verb in each name, 17 of the 21 tools are "get" tools, three are "create" tools and one is a "send" tool. The three "create" tools belong to email campaigns, SMS campaigns and templates, and the single "send" tool belongs to templates.